To prioritize next steps in a sale, a user can look at how buyers are engaging, and Claude can help with both tasks when it is connected to Dropbox DocSend. The same connection covers managing access for prospects and creating links for proposals and presentations. This sales support comes from the DocSend connector in the Claude marketplace.